**"Fixed deployment" and "provided servers" in Claude Code**

"Fixed deployment" and "provided servers" are two Claude Code patterns that give every user a set of MCP servers chosen by an administrator. Under fixed deployment, the servers are listed in the `managed-mcp.json` file, and servers that users configure in Claude Code don't load. Under provided servers, remote servers are listed in `managedMcpServers` in managed settings, and users keep their own servers as well.